Leadership wants a number before funding an agent-driven upgrade of a large media platform, and the engineering manager has nothing to base one on. Anthropic's engineers give a method in "How to prepare for AI-driven code modernization projects" (September 2026). During the pilot, when the Claude Code workflow completes the modernization on a small part of the codebase, the team measures token usage and extrapolates from it to the rest of the run. Anything the pilot couldn't see is treated as an unknown; the authors' example is reconciliation on a live codebase, the work created when other teams merge during the run. The resulting figure is therefore an estimate of the cost floor for the full modernization, and the manager should present it as a floor rather than an expected total.